Developer API keys and Admin API keys are the two kinds of API key on Claude Platform, each named for its main job. A Developer API key works with the APIs that call Claude, such as Messages, Files and Managed Agents. An Admin API key works with the APIs that manage and report on an organization, such as the Admin API and the Compliance API, and it can't call Claude.